Players of a text adventure game tend to double-tap the send button, so two server workers submit the same turn moments apart. The second worker receives a 400 while the first is still waiting for Claude's narration.

The game relies on Message Threads, a Claude Messages API beta (header `message-threads-2026-08-12`) in which each continue request names the previous response in `previous_message_id` and sends only new messages. The error here has `error_code` `thread_continue_in_flight`, meaning another continue request is still running.

One option is to wait for that other request to finish and continue from its response `id`. If it streams, use the `id` only after `message_stop`. The alternative is a replay, which suits a worker that can't see the other result: send the full conversation from the game's own history, including `system` and `tools`, with `"thread": {"type": "create"}`.